"Why does it care who I usually represent?" asks a firm associate who only wants help with chronologies and demand letters. The `cold-start-interview` skill in Anthropic's litigation-legal plugin (repository anthropics/claude-for-legal) asks which side the user mostly represents: plaintiff (asserting claims), defense (responding to claims), both, or varies by matter. It asks because risk calibration, demand-letter posture, discovery stance and chronology framing all differ by side, and two of those are exactly the work she has in mind. Her answer goes into the practice profile, the CLAUDE.md file that the interview writes. The profile carries it as the default, so downstream skills don't have to ask her every time.